# How to audit Claude Code managed settings before handing out gateway credentials

Managed settings are the Claude Code configuration that an administrator distributes to developer machines. When developers are about to use credentials for an LLM gateway (your organization's proxy to the model provider), review these points first.

1. **Look for forced-login keys.** `forceLoginMethod` and `forceLoginOrgUUID` cannot coexist with `ANTHROPIC_API_KEY`, `ANTHROPIC_AUTH_TOKEN`, or `apiKeyHelper`.

2. **Learn the two conflict messages.** Developers who hit the conflict report `This machine's managed settings require a first-party login`. If managed settings set `forceLoginMethod` to `"gateway"`, or also set `forceLoginGatewayUrl`, the text is `Administrator policy requires a Cloud gateway sign-in`.

3. **Choose one authentication path.** To let gateway credentials work, remove all three keys: `forceLoginMethod`, `forceLoginOrgUUID`, and `forceLoginGatewayUrl`. To keep the forced login, have developers remove the gateway credential and use the required sign-in. The two approaches cannot be combined.

4. **Check for a `modelPicker` lineup.** A lineup can replace the built-in options in the `/model` picker. When Claude Code shows a replacing lineup, the gateway's models must be added to it. If managed settings supply the lineup, developers have to ask you to make that addition.

5. **Cover model names that Claude Code doesn't know.** The other reason gateway models go missing from `/model` is that their names aren't in Claude Code's built-in list. Enable gateway model discovery for IDs that contain `claude` or `anthropic`, or add names with the model configuration variables.